An Admin API key is, by default, not accepted for inviting a member to a Claude Console organization. The Claude Admin API treats invitations as a sensitive action, and for those the default is an access token carrying the `org:admin` scope. With the token in `ANTHROPIC_AUTH_TOKEN` and `ANTHROPIC_API_KEY` unset, a Python script passes an address and a role, then reads back the invite's `id`, `email`, `status` and `expires_at`. The method is `client.organization.invites.create`.

```python
client = anthropic.Anthropic()

invite = client.organization.invites.create(email="user@example.com", role="developer")
print(f"{invite.email} expires_at: {invite.expires_at}")
```